Estimating details are kept from the customer even when the price is only approximate. Terms such as "ROM" or "rough order of magnitude", and references to text specs, path, model, hours or basis, are rejected by the outbound check if they appear in the sendable customer block, the same as any other basis label. This restriction applies to the budgetary estimate issued for path A lines, those priced without a drawing, by the quote-build skill of the Claude for Manufacturing plugin.